By matching Claude Code session activity against GitHub commits and pull requests, the analytics dashboard can separate work done with Claude Code's assistance from work done without it. That split is reported for merged pull requests and for committed lines of code, each at the organization level and the user level. A third figure, pull requests opened per user, shows each team member's PR activity. Together the three make up Claude Code contribution metrics, a public beta feature for Team and Enterprise organizations.